**Thinking titles vs. progress updates: same thing under two names?**

They are separate Claude Platform features. Both can feed a status line in your app, and the difference lies in the moment that each one covers.

- **Progress updates** belong to the steps between tool calls. They are short notes on what Claude found and what it does next, and each sits right before the call that it introduces. On the Messages API, you turn on their text by setting `thinking.display` to `"updates"` and sending the `thinking-display-updates-2026-08-18` beta with a supported model.
- **Thinking titles** are the option for a status line while Claude thinks.

Look at when your interface goes quiet. Silence across a run of tool calls points to progress updates, and silence during thinking points to thinking titles.